One cost column falls while its neighbour climbs, and the developer of a Claude-based SQL query helper for analysts suspects a bug in her tuning records.

Nothing is broken, because the columns measure different things. In the status table of an eval hill-climb (changing a Claude app round by round against a fixed eval), `$/run` is the per-run cost of that round's variant, and `spend` is the accumulated spend so far. The example table shows them diverging:

| round | $/run | spend |
|---|---|---|
| 0 | $2.60 | 2.60 |
| 1 | $2.97 | 9.70 |
| 2 | $1.40 | 12.90 |

Round 2 is the cheapest variant to run, yet total spend still grows. Both columns come from `cost_usd`. For budget tracking, cumulative spend is `sum(cost_usd)` over every `vN/results.jsonl` plus the billed `usage` of failed attempts in each variant's `errors.jsonl`.